A news publisher deploys everything through Argo CD, including the Claude Enterprise MCP tunnel to its article archive. To fix a wrong domain, an engineer copies a colleague's `helm upgrade` command containing `--set setup.force=true`.

Argo CD installs take a different route. When the tunnel's setup component issues the server certificate, he removes the stored domain and immediately starts a full sync with no `setup.force`:

```bash
kubectl -n mcp-tunnel patch secret mcp-tunnel -p '{"data":{"tunnel-domain":null}}'
```

New pods can't start until setup passes, so the sync follows without delay. Before editing any value, he turns off automated sync, records `setup.skip` and sets it to `false`. He restores both at the end of the correction.

These instructions reach research preview tunnels (**Beta** badge, **Beta token**, or no **Connect tokens** section in claude.ai) only on release 3.0.0 or later.